**Restoring task tracking on Opus 4.8, Sonnet 5, Fable 5, Mythos 5 and newer models**

An agent on one of these models has no todo or task-tracking tools by default from version 0.3.233 of the Claude Agent SDK for TypeScript, which removed them from the default tool surface. One way to retain them is an environment variable:

```bash
CLAUDE_CODE_ENABLE_TODO_TOOLS=1
```

Listing them in the `tools` option or referencing them in `allowedTools` works too. The names to use are `TaskCreate`, `TaskGet`, `TaskUpdate`, `TaskList` and `TodoWrite`.